**Q: Our night shift starts at 23:00. Does Claude for Manufacturing just cut the day at midnight by default?**

No. The `onboarding` skill tells Claude never to assume midnight and to ask about the production-day boundary as its own direct question, in the plant's terms. Its example wording is: *"Your 23:00 shift runs past midnight. Does its output belong to the day it started or the day it ended, and when does your production day begin?"* Files showing a 23:00 shift are the cue, but the question is asked even when the answer looks obvious. The reason is that a wrong boundary moves a whole shift of output to the wrong day on every report that follows.